**What can the EFS review role do with `review-cases/` compared with `review-responses/`?**

Cases are writable and responses are read-only. In the Enterprise Frontier Safeguards (EFS) Amazon S3 Terraform file for a customer-held bucket, the review role's policy is named `anthropic-efs-review-<bucket_name>`. Its `ReviewWritesCasesNamingTheKey` statement allows `s3:PutObject` on `review-cases/*` when the request uses SSE-KMS (`aws:kms`) and names the bucket's key by ARN. That statement doesn't demand an `If-None-Match` header. For reading, `ReviewReadsCasesAndResponses` grants `s3:GetObject` and `ReviewListsCasesAndResponses` grants `s3:ListBucket`, each covering both `review-cases/*` and `review-responses/*`. No statement in the policy lets the role put or delete anything under `review-responses/*`.